**Q: My shell alias runs `claude -w --bg my-feature` with no prompt, and it started erroring out. I always assumed flag order didn't matter.**

Order matters here. Claude Code 2.1.359, released January 5, 2027, changed three forms to exit with an error in some cases when no prompt is typed:

```
claude --teleport --bg <session>
claude -w --bg <name>
claude --resume --bg <id>
```

Each of them puts `--bg` between an option and its value. Put the value before `--bg`, so your alias becomes:

```
claude -w my-feature --bg
```

Apply the same reordering to the other two forms, with the session after `--teleport` or the ID after `--resume`, followed by `--bg`.